`anthropic.MessageNewParams` is a parameter type in the Anthropic Go SDK, as is `ToolUnionParam` and any other type with `Param` in its name. These structs exist to describe outgoing Claude API requests. Calling `json.Marshal` on one produces correct JSON. The reverse trip is only partly supported: decode JSON into the struct, encode it again, and the result may be missing values even though neither step returned an error.

```go
b, err := json.Marshal(original) // original is an anthropic.MessageNewParams
if err != nil {
	panic(err)
}
```